**Design note: how membership defaults differ between Claude Team and Enterprise plans**

Anyone setting up a Claude organization should know which self-service joining features are on from the start, because the two plans begin in different positions.

| Feature | New Team organization | Enterprise |
|---|---|---|
| Shareable invite link | Enabled | Disabled without SSO; not available with SSO |
| Member-to-member invites | Enabled | Disabled |

**Invite links.** On an Enterprise plan without single sign-on (SSO), an admin can enable the link in Organization settings > Organization and access. Any organization that uses SSO has no invite links and manages member provisioning through its Identity Provider.

**Member-to-member invites.** This feature lets people who aren't admins invite teammates by email. Admins turn it on or off in admin settings, and while it is off, sending invitations is limited to admins. An organization that turns it on still controls the outcome through the new member approval setting. "Approve one-by-one" is the default and holds each invite until an admin approves it. "Approve automatically" sends the invite right away so that the invitee can join immediately.

**Roles.** Enterprise plans add "Custom" to the roles that can be set for a member. Access for a Custom member comes from group memberships and custom roles. To see exactly what one of these members can access, find their row in Organization settings > Members, open the "⋮" menu at its right side and choose "View effective role."